A developer who has no ready dataset, and no method of producing one without manual work, can spend a long time composing an eval's questions and the reference answers, called golden answers, that go with them. One option worth considering is to have Claude generate the questions. That suggestion appears in "Building evals", the Claude Cookbook recipe of March 3, 2024, which also points out that this writing is typically a one-time fixed cost.